**What's the point of "pinning" MCP tools? I assumed a server's tools were stable once I connected.**

They aren't guaranteed to be. A Model Context Protocol server can change its tools at any time, including halfway through one of your conversations. Pinning, a beta capability of the MCP connector in the Claude Messages API, addresses that. Send either `mcp-client-2026-09-15` or `mcp-client-2026-11-21` as your beta header, and the API records the tool list that each server returns. You can then pin that list, so a change on the server doesn't alter the tools Claude receives partway through the conversation.

The older `mcp-client-2025-11-20` header has no pinning. Send only one MCP beta header, chosen from those your platform accepts.